**A task the team knows is difficult**

Users of an application can often name a request that gives it trouble. That request belongs in the test set when comparing Claude API effort settings. A sample made only of routine work tends to score alike at each level, which can make the lower setting look sufficient when difficult tasks were never tried. Higher effort justifies its price on such tasks, so the effort sweep needs a known hard case.